**How Claude Code words an early background service exit in agent view, and a silent exit**

Two details change the wording when Claude Code's background service (the host process for background sessions) exits before it becomes reachable. The first is where you were working. Opening the session from agent view puts the usual reason after the prefix `Couldn't start the background service`. The second is whether the service left any output. A service that quit silently gives Claude Code no error line to quote, so the message reads `nothing on stderr` in that spot.